XML tags and role prompting are two prompt engineering techniques that were popular with earlier AI models and are less necessary with models like Claude, according to Anthropic's article "Best practices for prompt engineering for 2026" (November 10, 2025). XML tags add structure to a prompt, and role prompting defines an expert persona or perspective in the query. The article does not dismiss them: readers may still encounter both in older documentation or find them useful in specific situations.